**Questions and answers on designing lesson handouts on a Design canvas**

These answers describe the instructions in `rendering/claude-artifact.md`, a file of the `k12-lesson-plan-creation` skill in Anthropic's anthropics/k12-teacher-skills repository.

**What does Claude supply when it creates the canvas?**
Only the lesson title. The canvas is created from the Design type, and the artboards, which are the individual printed pages, are written later. No canvas is made if none of the lesson's documents became Design pages.

**Whose formatting rules apply after that?**
The creation reply returns the Design type's own instructions along with the canvas link, and Claude follows them for writing canvas data and formatting artboards. A second tool may be needed to read and write that data, and Claude should load it before deciding that writing is impossible.

**The Design type has a "never emoji" rule. Does it bar emoji on a child's worksheet?**
No. The file explains that the rule concerns icons in polished design work. Picture cues on a child's page are fine, and color, illustration and emoji are welcome.

**What should a handout feel like?**
It should be made the way "a gifted teacher with a designer's eye" would make it: warm, visual, generous and instantly clear about the first step. That includes large, friendly type for young readers, a place of honor for the rule or big idea, open writing room, and a home-language gloss next to key words if the teacher named a language.

**Which visuals are drawn with Python instead?**
Math figures that must be exact. The list is coordinate planes, number lines, grid or dot paper, bar and line charts, fraction bars, clock faces, labelled shapes, circles and angles. Any other figure is constructed from lines, polygons, circles, arcs, dots and text.